**Running an entire Claude Code session as one subagent**

Sometimes you want the main conversation in Claude Code, rather than a delegated worker, to operate with a subagent's model and tool restrictions. You can launch the session that way with a custom subagent or with a built-in one like `Explore`. Once it starts, the header displays the agent's name in the form `@<name>`, which shows that it took effect. The command-line flag for this is `--agent`:

```bash
claude --agent code-reviewer
```